A form builder lets each customer design their own fields, and the backend creates a different JSON schema per form. On a busy morning, Claude API requests start failing with 429, including those for a form whose schema worked yesterday.

The response is a `rate_limit_error` with the error code `schema_compilation_rate_limit_exceeded`. With JSON outputs, the structured outputs feature that makes Claude's response follow a schema, the API compiles the schema before Claude runs. This error arrives at that stage and means the organization has spent its share of compile time, for example by sending many different schemas. Once that happens, even a previously compiled schema can be refused.

The developer can retry later or send fewer different schemas, perhaps by sharing one among similar forms. On Amazon Bedrock and Claude Models on Google Cloud (Google managed), the same case returns a 529 error instead.